`ZoomMtg.setZoomJSLib()` sets the CDN path in Client View, the full-page mode of the Zoom Meeting SDK for Web. The call is optional and is meant for China or for custom hosting. In the Zoom plugin's initialization example it appears commented out, placed between the browser compatibility check and the WebAssembly preload:

```javascript
ZoomMtg.setZoomJSLib('https://source.zoom.us/{VERSION}/lib', '/av');
```